**Am I right that Lawtern in Claude can calculate a procedural deadline even when e-Doręczenia is involved?**

Yes. The terminy skill in the Lawtern plugin for Claude performs legal calculations with Lawtern's calculators, and one of them is the end date of a civil or procedural deadline. The listing says this also applies with e-Doręczenia, PUE ZUS and the information portal ("portal informacyjny"). Deadlines are only part of what terminy computes: it also handles limitation periods ("przedawnienie"), statutory interest and interest for delay. The skill's name means "deadlines" in Polish. According to the Lawtern listing, answers from the plugin are informational and do not constitute legal advice.